A person asked to sign a document does not need to install an app or create an account when the request comes through RIA Sign, a plugin in the Claude marketplace. The request arrives as a WhatsApp message, and the signing happens either on a mobile web page or within a native WhatsApp Flow.